**One account on both sides for swaps and bridges**

Transactions tagged SWAP, BRIDGE and the like on Tres Finance are handled by an ERP rule whose income side and expense side point to one identical account. In practice the same account value appears in both fields:

```json
"accounts": {
  "income_account": "131",
  "expense_account": "131"
}
```

This symmetric assignment defines a clearing rule, one of the tag-based rule types in the tres-erp-rule-suggestions skill that ships with the TRES Finance plugin for Claude Code.